Dropping all write restrictions does not remove pinned ancestor directories or the `EXDEV` boundary between top-level directories on Linux. With the entire tree bound writable, the sandbox takes the same shape as under `allowWrite: ["/"]`, top-level covers included. Two setups in Anthropic Sandbox Runtime (srt) lead there: a library caller supplying no write config while a mask or `denyRead` entry still causes pinning, and `filesystem.disabled` while credential masks remain active.